Ben maintains an open-source library. Days after Claude opened a pull request for him, he noticed his plan usage ticking up each time a reviewer commented or a flaky test failed, even though he hadn't typed anything.

The pull request came from a thread in Projects, the Claude Code public beta where Claude runs each task as its own thread. An idle thread that is watching a pull request wakes up when CI fails or a review comment arrives on it, and it uses the plan again at that point. To end this, Ben opens that thread and asks there for it to stop watching the pull request.